Three choices exist for plugin options and secrets that Claude Code set aside after your organization swapped in a marketplace of the same name. Restoring exposes them to whichever plugin is installed under that `name@marketplace` id, even one from the new marketplace, and a set-aside value can be dropped if the id already has a value for that option. Doing nothing keeps them set aside. Deleting them takes the `--discard` flag of `claude plugin restore-set-aside`, in v2.1.321 or later:

```bash
claude plugin restore-set-aside formatter@my-marketplace --discard
```